Midway through a session, a Claude API agent may turn out to need a tool that it did not start with. Adding that tool to the tool list directly, or removing others, invalidates the prompt cache. What the agent needs is discovery that leaves the existing prefix as it is and puts new schemas after it. Tool search behaves this way, appending definitions rather than replacing them.